A developer working on warehouse inventory software calls the Claude API with her own HTTP code and no SDK. Short requests work, but slower ones sometimes fail while the connection sits quiet waiting for the reply.

Some networks drop idle connections after a variable period of time, and the request can then fail or time out without a response from Anthropic. In a direct API integration like hers, setting a TCP socket keep-alive can reduce the impact of these idle connection timeouts on some networks. The keep-alive is an option set on the network socket.

The Anthropic SDK sets a socket option for TCP keep-alive itself, so moving to the SDK is another way to get it. A keep-alive reduces the impact only on some networks. For long-running requests, especially those over 10 minutes, she should also consider the streaming Messages API or the Message Batches API.